Tomás is writing a small HTTP wrapper for an internal finance tool. Each ticket in the tool stores the identifier of someone's request for a larger Claude spending allowance. His first draft put that identifier in a query string, and he wants to confirm where it belongs before shipping.

In the Claude API, the Get Spend Limit Increase Request endpoint takes the identifier in the URL path. It has one path parameter, `spend_limit_increase_request_id`, a string holding the ID of the spend limit increase request to retrieve. Tomás appends the stored value as the last path segment:

```bash
curl https://api.anthropic.com/v1/organizations/spend_limit_increase_requests/$SPEND_LIMIT_INCREASE_REQUEST_ID \
    -H 'anthropic-version: 2026-10-21' \
    -H "Authorization: Bearer $ANTHROPIC_API_KEY"
```

His wrapper function therefore needs one required string argument, which fills the `{spend_limit_increase_request_id}` slot of the GET path.